**Q: I assumed the MCP Authorization Interest Group spins up a new subgroup with its own channel for every auth topic. Which subgroup should I join for my idea?**

There isn't one to pick. In the Authorization Interest Group of the Model Context Protocol (MCP), discussion and rough consensus happen in one channel, `#auth-ig` on the MCP Contributors Discord, and on one recurring call. Topics get their own Discord thread inside that channel, and there are no per-topic channels. The group's work products are drafts and demos rather than new standing groups. For your idea, open a thread in `#auth-ig` or request a slot on the Auth IG call, which runs every 2 weeks for 45 minutes.